**The `claude-agent-sdk-demos` repository**

`anthropics/claude-agent-sdk-demos` is the GitHub repository of example agents for the Claude Agent SDK, the Python and TypeScript SDK for building AI agents that work autonomously. Its address is https://github.com/anthropics/claude-agent-sdk-demos. The examples are complete agents, and they include an email assistant, a research agent and more. It is a suggested next stop after you create your first agent.